`organization_compliance_restricted` appears in `error.details.error_code` on a 403 from the Claude Compliance API's project or file delete in the new projects experience. It means that one of the organizations the key reaches has compliance settings that do not allow this kind of project to be deleted through the Compliance API. Do not retry the request. If the content has to be deleted, contact your Anthropic representative.